**Having Claude review a pull request from GitHub Actions**

For an automated review covering code quality, potential bugs and performance issues, Anthropic's example passes Claude Code this input:

```yaml
prompt: "Review the PR changes. Focus on code quality, potential bugs, and performance issues. Suggest improvements where appropriate. Write your review as markdown text."
```

Before that step, an `ubuntu-latest` job fetches the repository using `actions/checkout@v6` with `fetch-depth: 0`. The job starts on two `pull_request` event types, `opened` and `synchronize`. The step that receives the prompt has the id `code-review` and uses the Claude Code Base Action, `anthropics/claude-code-base-action@beta`, whose README presents this workflow as its PR code review example.